Reacting to writes, instead of polling, is one way to learn about new Safety Case files (Anthropic's investigation requests) and Safety Notice files in Enterprise Frontier Safeguards (beta) on Amazon S3. A match isn't always a new case: Anthropic can overwrite a Safety Case file, such as when the case closes, so check its `status`. The bucket itself stays untouched. The setup is an Amazon EventBridge rule for `PutObject` and `CompleteMultipartUpload`, with AWS CloudTrail data events enabled on `review-cases/` and `review-notices/`.